**Called Claude's token counting method in Python and got an object back. Where's the number?**

Look at `input_tokens`. The response from the Claude API's `count_tokens` endpoint (`POST /v1/messages/count_tokens`) carries the token count in that field. With the Anthropic Python SDK, you read it as an attribute, `resp.input_tokens`:

```python
from anthropic import Anthropic

client = Anthropic()
resp = client.messages.count_tokens(
    model="claude-opus-5-6",
    messages=[{"role": "user", "content": "How long is this sentence?"}],
)
print(resp.input_tokens)
```

If you only need the integer, chain `.input_tokens` directly onto the call. The number applies to the model you passed, here `claude-opus-5-6`, so use the ID you intend for inference.